A text or email drafted by Claude on an Android device is sent by the user from their own messaging or email app, in the usual way, after a chance to review and edit the pre-filled wording. Getting there starts with a request such as "Draft a message to my study group about canceling tonight's session." Claude responds with a preview, and the element the user taps to open the messaging or email app is the message card.